**I cloned our repo, which has an `.mcp.json`, but the MCP server won't connect in Claude Code. It works for my coworker. What am I missing?**

For a project-scope server that starts with a command like `uvx --from "mcp[cli]==2.4.0" mcp run path/to/server.py`, check three things on your machine:

1. uv is installed, since it provides `uvx`.
2. The API that the server calls is running. A room booking server, for example, needs its booking API.
3. You launched `claude` from the repository's root folder.

On the third point, the path in the command is relative. If you start in a subfolder, Claude Code searches for `path/to/server.py` inside that subfolder, and the connection fails.